The `k12-check-for-understanding` skill in Anthropic's GitHub repository anthropics/k12-teacher-skills instructs Claude to keep number values within the range that the math standard and the grade expect. Its reasoning runs in both directions. Numbers above that range turn a conceptual check into "an arithmetic obstacle course", and numbers below it let a student simply count to the answer.